**I've got three old finals from my professor. Can Anthropic's Law Student Plugin use them to tell me what might be on this year's exam?**

There is a skill for that purpose. `/law-student:exam-forecast [class]`, part of the Law Student Plugin in the claude-for-legal repository, analyzes past exams from the same professor and forecasts the upcoming one. Same-professor exams are also singled out as especially useful material to bring to the plugin's cold-start interview. Read the result with its caveat in mind: the skill uses an `[UNCERTAIN — framing]` marker to note that a forecast is a weighting for study time, not a prediction.